Keisha opened a savings account at the bank where she already has checking. She ran through the connection steps in Claude again, and the result read "Nothing new was linked."

This message comes from Personal Finance, Claude's beta on Pro, Max, and Ultra plans in the US. Both "Nothing new was linked." and "[Bank] is already linked." mean that Claude found no new account. To add the savings account, she links the bank again. In Plaid, the network through which she signs in to the bank, she shares the new account and every other account she wants Claude to read, so she selects checking too. If Claude says the bank is already linked and offers options, "Switch to the new link" is the one for adding an account; Claude then reads only the accounts shared this time.